"Are these similar to the first two?" is a follow-up question that works on the Claude API even when the latest message contains only the newly added pictures. Copying the first two into that message's `content` is not needed. Vision models such as Claude Sonnet 5.6 can draw on all images that appeared in previous turns of the conversation history sent with the request. Fresh images go into a later `user` turn as ordinary `image` blocks, written exactly as they were in the first turn of the multi-turn conversation.